**Q: The listing for Claude's effort feature says "ZDR eligible." What does that stand for, and are there caveats?**

ZDR is zero data retention. Effort, the Claude Platform parameter that controls how many tokens Claude spends when it responds, is eligible for zero data retention, and it is eligible for HIPAA readiness too.

Keep two qualifiers with that statement. The zero data retention eligibility comes with restrictions that apply to Covered Models, so it isn't unconditional for every model. And effort itself is available on select models only, among them Claude Opus 5.6, Claude Sonnet 5.6 and Claude Haiku 5.5 on the Claude API. On a supported model you set it with `output_config.effort` in a Messages API request.